**Glossary: terms for keeping Claude's tool calls parallel**

**Parallel tool use.** Claude calling multiple tools in a single response, so that one assistant turn holds several `tool_use` blocks. Claude 4 and later models do this by default when a request benefits from multiple tools.

**Result message.** The user message that answers a tool-calling turn in the Messages API. It should carry the `tool_result` blocks for all calls of that turn. Keeping them in one message maintains parallel tool use. Giving each result its own user message reduces it, since such a history "teaches" Claude to avoid parallel calls.

**Async tools.** An optional feature for slow custom tools, in which a call can have more than one `tool_result` block. The single-message rule covers the first block of each call, so those first blocks still travel together. A call that is still running delivers its later blocks in later messages.

**`<use_parallel_tool_calls>` prompt.** The stronger system prompt, recommended when default prompting yields too few parallel calls. Wrapped in tags of that name, it opens with these sentences:

```text
For maximum efficiency, whenever you perform multiple independent operations, invoke all relevant tools simultaneously rather than sequentially. Prioritize calling tools in parallel whenever possible.
```

It goes on to give examples, such as reading 3 files with 3 parallel calls, and asks Claude to err on the side of maximizing parallel calls.

**Tool runner.** An abstraction in the SDK for developers who don't want to build the tool-use machinery by hand. The agentic loop, error wrapping, and type safety are handled automatically.